**Supplying secrets to self-hosted Claude Managed Agents under Docker Compose**

Before a first start, self-hosted Claude Managed Agents needs a database role, three generated secrets and your Claude API key. This shell block, run in the directory that contains `docker-compose.yml`, generates the secrets with `openssl` and leaves the placeholder `sk-ant-...` for you to replace:

```bash
(umask 077; set -C; cat > .env) <<EOF
CMA_PG_USER=cma_server
CMA_PG_PASSWORD=$(openssl rand -hex 32)
ANTHROPIC_API_KEY=sk-ant-...
CMA_SERVER__API_KEY=$(openssl rand -hex 32)
CMA_STORE__CREDENTIALS_ENCRYPTION_KEY=$(openssl rand -base64 32)
EOF
```

The result is the `.env` file, from which Compose takes the values. On later runs, reuse that file instead of recreating it.